`anthropic.BetaFileListParams` configures a file listing in the Anthropic Go SDK, and two of its fields matter for Claude Managed Agents (beta). `ScopeID`, set to `anthropic.String(session.ID)`, limits the results to the files of that one session. `Betas` holds a slice of `anthropic.AnthropicBeta` values and carries the managed-agents beta constant, `anthropic.AnthropicBetaManagedAgents2026_04_01`. The filled struct is passed to `client.Beta.Files.ListAutoPaging`.

```go
params := anthropic.BetaFileListParams{
    ScopeID: anthropic.String(session.ID),
    Betas:   []anthropic.AnthropicBeta{anthropic.AnthropicBetaManagedAgents2026_04_01},
}
files := client.Beta.Files.ListAutoPaging(ctx, params)
```